Over a few weekends, independent developer Ines built a way for Claude to reach her recipe-costing service. Restaurant owners have asked how to install it. She assumed that a listing with Anthropic would require partner status, so she has been searching for an application form.

No such application comes first. What she built is a connector, a connection to an MCP server that lets Claude read from and act in an external service. Anyone on a paid Claude plan can submit a connector or a plugin (an installable package of skills, connectors, commands, and agents) to Anthropic's directory for review without applying to a partner program first.

Ines needs a paid plan, and her submission goes to review. One rule differs for organizations: on Team and Enterprise plans, an Owner submits it. If she were a member of such an organization, she would ask an Owner.